**Q: Most of our requests to the Claude API don't specify an inference geo at all. What decides the geo then, and can I set it per workspace?**

The Workspace's default inference geo applies when a request omits the parameter. You set it through `data_residency.default_inference_geo` in Update Workspace (`POST /v1/organizations/workspaces/{workspace_id}`, beta organization API), and the value is either `"global"` or `"us"`.

One rule ties it to the neighboring field: the default must be a member of `allowed_inference_geos`, the list of geos the Workspace permits. A default of `"global"` with an allowed list of `["us"]` breaks that rule. The exception is when `allowed_inference_geos` is `"unrestricted"`, where the membership requirement doesn't apply.

```json
{
  "data_residency": {
    "allowed_inference_geos": ["global", "us"],
    "default_inference_geo": "us"
  }
}
```